A family-history app has a "report a problem" button, yet the reports it collects say only that a life story failed to generate. Its Go developer needs something that points to the exact Claude API call when writing to Anthropic support.

The request ID serves that purpose. It arrives in the response headers, and the Anthropic Go SDK copies it into the `RequestID` field of `*anthropic.Error`, the type returned for non-success status codes:

```go
if err != nil {
	var apierr *anthropic.Error
	if errors.As(err, &apierr) {
		println("Request ID:", apierr.RequestID)
	}
	println(err.Error())
}
```

Existing logs may already contain it. For an error status, the text from `err.Error()` includes both the status code and any request ID, so older reports that saved the full message can still be matched.